Marco is wiring up per-customer attribution for a restaurant inventory assistant on Amazon Bedrock. To move quickly, he considers connecting the production AWS account to whichever Anthropic organization is handy and switching it later.

Switching later is not self-service. User profiles, whose IDs attribute requests to end customers, are held by an organization, and each AWS account that sends those IDs to Amazon Bedrock must be linked to it first. Marco can't unlink an account or project himself, so he should choose the organization carefully before linking anything. If he also serves those restaurants on the Claude API, the right choice is the organization that serves them there.

A second check belongs before the first link. Any business that offers its end customers zero data retention (ZDR) should plan how to separate traffic with its Anthropic account team before linking anything.